A user who finishes ideation without a clear, specific idea that excites them is sent back to iterate on intuition pumps, the ideation tools of Skill 1. Before that checkpoint, the idea is tested against PubMed: what precedents and adjacent work exist, how general the problem is, which methods have advanced and how much competition there is. That search is Literature Integration Point 1, in Phase 2 of the Skill 9 workflow of the scientific-problem-selection skill in Anthropic's Bio-Research plugin.